Over lunch, the CTO of a travel-booking startup asks Rafael, her backend lead, a question out of curiosity: if someone at Anthropic ever looked at their data, would the company be able to see it?

Rafael points to the Compliance API. Its activity feed has an `anthropic_access` type, recorded when an Anthropic employee accessed customer data under a permitted access reason:

```http
GET /v1/compliance/activities?activity_types[]=anthropic_access
```

The `reason_code` field gives that reason as `"incident_response"`, `"safety_review"` or `"unspecified"`. The optional `accessed_at` is a date-time stating when the data was accessed, and it can be null. A record may also include `accessor_department`, the employee's team or department, and `resource_details`, the resource that was accessed, such as a `"message"` (a Messages API request). Some records name no resource, and more resource kinds will be added, so clients should accept any value.